**Reading a request log: three responses from a text editor session**

A log of Claude's text editor tool at work is easiest to follow through the `stop_reason` field of each Messages API response. The text editor tool, named `str_replace_based_edit_tool`, is an Anthropic-defined tool for viewing and changing text files, and the developer's application runs it. This log follows Anthropic's example, in which `claude-opus-5-6` repairs a syntax error in `primes.py`.

*Response 1, `stop_reason: "tool_use"`.* The model asks to `view` the file, and the application returns its contents.

*Response 2, `stop_reason: "tool_use"`.* The model reports a missing colon and requests a change:

```json
{
  "type": "tool_use",
  "id": "toolu_01PqRsTuVwXyZAbCdEfGh",
  "name": "str_replace_based_edit_tool",
  "input": {
    "command": "str_replace",
    "path": "primes.py",
    "old_str": "    for num in range(2, limit + 1)",
    "new_str": "    for num in range(2, limit + 1):"
  }
}
```

At this point `primes.py` is still broken. A `tool_use` block is a request, and writing to disk is the application's job. Before it writes, the application should confirm that `old_str` occurs at one location only, since additional matches would alter text that nobody meant to touch.

The next outgoing request carries the earlier messages, the assistant turn containing that block, and a user message with the outcome:

```json
{
  "type": "tool_result",
  "tool_use_id": "toolu_01PqRsTuVwXyZAbCdEfGh",
  "content": "Successfully replaced text at exactly one location."
}
```

The `tool_use_id` repeats the `id` of the call it answers, and a one-line confirmation is enough for `content`.

*Response 3, `stop_reason: "end_turn"`.* No tool call appears. The content is a single text block in which `claude-opus-5-6` explains that line 19, in `get_primes`, lacked a colon and shows the line before and after the fix.